**A beta name is portable, but acceptance is not guaranteed**

A beta name is the identifier sent to enable an experimental Claude feature, such as `context-management-2025-06-27` for context editing. The name is identical on every platform that accepts it, so there are no platform-specific spellings to learn. Identical naming does not mean universal support: not every platform accepts every beta, and a beta that works on the Claude API may not be accepted on another platform that offers Claude.